**Two kinds of "Invalid `signature`" error?**

*Writing an error classifier for the Claude API. Should every ``Invalid `signature` in `thinking` block`` message be treated as edited history and retried with `"drop_block"`?*

No, split on what follows that clause. When the message continues with "The block is bound to a different conversation", it is the history-editing check on models such as Claude Opus 5.6: the system prompt, tools or an earlier message changed, and the beta `prefix_mismatch_behavior: "drop_block"` setting can recover the request.

When that sentence is absent, the signature itself was tampered with. This case is always a 400, whatever value `prefix_mismatch_behavior` has, so routing it to a `"drop_block"` resend achieves nothing.